A monitoring panel written by Tomás draws a spinner when a hook starts and clears it when the hook responds. It works for most hooks, yet the script that runs around conversation compaction never gets a spinner, and he suspects a bug in his listener.

His code is fine. In the TypeScript Agent SDK, the `includeHookEvents` option of `query()` adds hook lifecycle messages to the stream, but some hook events, such as `Notification`, `SessionEnd`, `PreCompact`, and `PostCompact`, never produce an `SDKHookStartedMessage`, even with that option set to `true`.

For those events Claude Code sends less. It emits an `SDKHookProgressMessage` while a command hook that runs for more than a second produces output. It emits an `SDKHookResponseMessage` only when a hook that runs in the background finishes. Tomás should therefore handle progress and response messages for these events without expecting a started message before them.